**Shortcut: treat missing details as success?**

*Code review question. A colleague marks a Managed Agents turn as fine whenever `stop_details` on `session.status_idle` is `null`. Looks tidy to me. Any catch?*

There is one, and it lets refusals through. In Managed Agents (beta), `stop_details` is `null` on every turn that wasn't refused, which makes the shortcut tempting. A refused turn can have a `null` `stop_details` as well, though, so the empty value fits both outcomes and proves nothing by itself.

When `stop_details` is `null`, go on to `stop_reason.type` on the same `session.status_idle` event. If that says `"refusal"`, the turn was refused. The full rule is to treat a turn as refused when either `stop_details.type` or `stop_reason.type` is `"refusal"`. Both are needed, because `stop_reason.type` can read `"end_turn"` on a refused turn.